Fatima pushed a device-management profile meant to make Claude Desktop on 3P use her hotel group's identity provider when it fetches settings from the bootstrap server. No error appears, yet employees are still shown a device code instead of the browser sign-in. In the profile she had created separate values named `bootstrapOidc.clientId` and `bootstrapOidc.issuer`.

That layout is the cause. In an MDM profile, `bootstrapOidc` (the key that names the OpenID Connect provider, since version 1.10628.0) must be written as one JSON string. Separate values such as `bootstrapOidc.clientId` do not work, and the app silently uses the device-code sign-in instead.

She removes the split values and creates one key named `bootstrapOidc`, whose string content is:

```json
{"clientId":"hotel-desktop-client","issuer":"https://login.example.com"}
```

Because the fallback is silent, a device code appearing at the bootstrap sign-in is the symptom to watch for after deployment.